On a Monday morning, a security analyst is handed one suspicious link to a fraudulent app. He suspects that whoever published it runs more than this single listing, and he would like to see everything connected to it without spending days following leads by hand.

Outtake's Recon Agent addresses that problem. It is a cyber investigator that Outtake built on Claude. Its starting point is a single threat indicator, which in the analyst's case would be the one link he holds. From there it traces the full adversarial network behind the indicator.

The speed claim comes from the claude.com description of the webinar "Long Running Agents: How Outtake built a cyber investigator on Claude", which says that the Recon Agent completes this tracing in minutes.